Claude Fable 5, according to Anthropic, is particularly effective at carrying out multi-step workflows on its own for extended periods of time. While it works, it tests and evaluates its results. Anthropic gives three examples of such workflows: conducting deep research that it incorporates in a first-draft memo, performing due diligence before generating board presentations, and going through a folder to redline multiple contracts.